Download Skill Version Content, an operation in the Claude platform's beta Skills API, downloads a skill version's content as a zip archive. It is a GET request whose path has two placeholders, `{skill_id}` for the skill and `{version}` for the version, followed by the final segment `content`.

```
GET /v1/skills/{skill_id}/versions/{version}/content
```

Without the trailing `/content`, the same GET path is a different operation, Get Skill Version.